Hana maintains a grading assistant for a language school. She is adding a stop button and wonders whether pressing it will also spin up the session's working environment when that environment is not running.

Her session is a Managed Agents session on Amazon Bedrock (a beta API), and the environment in question is its sandbox. Events reach the session through Send Events:

```
POST /anthropic/v1/sessions/{session_id}/events
```

A Send Events request tries to start the session's sandbox if none is running, with one exception: a request that holds only `user.interrupt` events. So if Hana's stop button sends a `user.interrupt` event by itself, the request makes no attempt to start the sandbox. If she puts any other event in the same request, such as a `user.message`, the exception no longer applies, and the request tries to start a sandbox when none is running.